**Q: My understanding is that everything our people do in Claude for Government gets deducted from the credit balance. Correct?**

Only part of it does, and the seat tier decides which part. In Claude for Government, usage on self-managed seat tiers draws directly from the balance of the organization's billing account, which is the funding pool of credit that Anthropic sets up for your tenant. Usage on Anthropic-managed seat tiers is handled differently: the seat price covers it, and it is not drawn from the account balance.

So when the available balance on the tenant Billing page drops, the usage behind that drop came from self-managed tiers. The same split governs spend caps, which count self-managed usage and ignore usage on Anthropic-managed tiers.